**Q: I ran my own audit on the support-desk example in single-agent-loop-kit. Is there a recorded run where a subagent gets turned into a tool, so I can see what that looks like?**

Yes. The GitHub repository anthropics/single-agent-loop-kit keeps a second real run of the support-desk example beside the first one, in `examples/support-desk/example-run/as-tool/`. It covers a fresh baseline, meaning the system as it started, and one change in which the `diagnostics` subagent is called as a tool. You picked the right order by auditing first. The run's README says "Read it after your own audit, not before," because the plan stored in that folder gives away the verdicts on the subagents.